**What is Claude Sonnet 5 especially good at, and how much rework should I plan for?** I'm scoping an upgrade for an internal code-review bot that currently runs on Claude Sonnet 4.6, and my manager wants an estimate.

**Answer:** Coding and agentic tasks are where Claude Sonnet 5 is particularly strong, so a code-review bot is a natural fit. For the estimate, don't assume a rewrite: prompts written for Claude Sonnet 4.6 perform well on Claude Sonnet 5 out of the box. Run your current prompts unchanged first, then tune only where the behavior differs from what you need. Areas that often need attention on Claude Sonnet 5 include response length, the effort setting (which trades capability for speed and cost), and thinking, which is now on by default.